`zoomCampaignSdk` can turn out to be undefined in a Zoom Contact Center web integration. The Contact Center web troubleshooting guide in the Zoom plugin, a partner-built Claude plugin in Anthropic's knowledge-work-plugins repository, traces this to timing: the calls happen before the SDK's readiness event has fired. Its fix is to wait for that event before calling any SDK method. The event to wait for is named:

```
zoomCampaignSdk:ready
```